Five parties exchange messages when an MCP client is authorized through a company's identity provider (IdP) in one Model Context Protocol design. The browser carries the login redirect, the IdP logs the user in and evaluates policy, the MCP client requests tokens, the MCP authorization server issues the MCP access token, and the MCP resource server answers API calls with data. This is the flow of SEP-990, created on 2025-06-04, a Final proposal that omits protocol changes made after finalization.